**How to start a caption listener with the Zoom Windows Meeting SDK**

These steps follow the C++ captions guide in the Zoom plugin for Claude (`skills/meeting-sdk/windows/examples/captions-transcription.md`).

**1. Include the two required headers.** Closed captions and live transcription need both:

```cpp
#include <meeting_service_interface.h>
#include <meeting_service_components/meeting_closedcaption_interface.h>
```

**2. Know where the controller comes from.** The caption controller, `IClosedCaptionController`, is returned by `GetMeetingClosedCaptionController()` on `IMeetingService`.

**3. Declare the event listener.** The guide labels this Step 1 of the implementation. The listener is a class that derives from `ZOOMSDK::IClosedCaptionControllerEvent` and overrides its virtual callbacks. The example calls it `ClosedCaptionControllerEventListener`. The excerpt below leaves out the overrides:

```cpp
class ClosedCaptionControllerEventListener 
    : public ZOOMSDK::IClosedCaptionControllerEvent {
public:
    using TranscriptionCallback = std::function<void(const std::wstring&, unsigned int)>;
    using CaptionCallback = std::function<void(const std::wstring&, unsigned int)>;
    
    ClosedCaptionControllerEventListener(
        TranscriptionCallback onTranscription = nullptr,
        CaptionCallback onCaption = nullptr
    );
    virtual ~ClosedCaptionControllerEventListener() = default;

    // overrides of the virtual callbacks go here

private:
    TranscriptionCallback m_onTranscription;
    CaptionCallback m_onCaption;
    std::string wstringToUtf8(const std::wstring& wstr);
};
```

**4. Decide which constructor arguments to supply.** `onTranscription` and `onCaption` are both optional because each defaults to `nullptr`. The two aliases, `TranscriptionCallback` and `CaptionCallback`, name the same type: a function that accepts a `const std::wstring&` and an `unsigned int` and returns nothing. The header file also includes `<functional>`.

**5. Note the helper.** The class declares a private `wstringToUtf8` function that turns a wide string into a `std::string`.